A developer at a scheduling-software company stores a profile for each end user through Anthropic's user profiles. After he upgraded the Anthropic Python SDK from 1.2.0, his code that relied on `relationship` no longer matched the SDK.

Version 1.3.0 (2026-09-01) explains it. For beta user profiles, that release removed `relationship` in favor of `access_type`, so his fix is to move to `access_type`. It also added `external_user_onboarded_at`.

Two more changes followed while the feature was in beta. Version 1.5.0 (2026-09-10) added the `user-profiles-2026-09-04` beta value and `external_user_details` on user profiles. Version 1.6.0 (2026-09-15) added a `workspace_id` parameter to the user profiles methods, which he needs 1.6.0 or later to pass.

User Profiles later left beta: version 1.16.0 (2026-10-20) made them generally available.